Viktor runs developer tooling for an engineering group. Over time, dozens of directories have each gained their own CLAUDE.md, the instruction file that Claude Code reads, and most repeat nearly the same conventions. Whenever a rule changes, he opens a pull request that edits every copy, and he usually misses a few.

A plugin published in an internal marketplace addresses this. In Claude Code, such a plugin can replace many per-directory CLAUDE.md files with one set of conventions that everyone installs. Viktor gathers the shared rules into the plugin, makes it available through his group's internal marketplace, and has each developer install it.

He does not have to remove every directory file. Claude Code's large-codebase settings are independent and layer on each other, so a package with conventions specific to its stack can keep its own CLAUDE.md next to the plugin.